**Is Claude's fine-grained tool streaming compatible with zero data retention, or does enabling it rule that out?**

Enabling it doesn't rule it out. Fine-grained tool streaming is eligible for zero data retention (ZDR), with one condition attached: restrictions apply to Covered Models. Check whether the model you call is a Covered Model and what those restrictions mean for it before relying on ZDR.

Keep two questions apart here. The feature itself, which you turn on with `eager_input_streaming` so that tool input streams without server-side buffering or JSON validation, is available on every Claude model. The Covered Models caveat concerns ZDR eligibility, and the eligibility applies to the `/v1/messages` endpoint.